**Q: We run the openshell-policy collector against a gateway that restarts now and then. Could lost log lines make a rule look unused and get it trimmed?**

The openshell-policy reference in anthropics/claude-quickstarts guards against that. When the OpenShell gateway stops answering, the collector (`agentpolicy collect-audit`) tries again, and its saved cursors show what the outage cost. If the gateway reports skipped lines, or cannot resume a stream from the saved cursor because its buffer moved on or it restarted, the collector records an `audit_gap`. `shrink`, which removes unused grants, refuses any window that contains one. After losing a cursor, the collector replays whatever the gateway still buffers. That replay can count an event twice, which only overstates use.